**Questions to Ask Before Adding Databases on AWS to Claude**

A developer who is considering the Databases on AWS plugin from the Claude marketplace on claude.com can answer several practical questions from its listing.

*Has anyone checked who the developer is?*
Yes. The plugin's developer tier is Verified, a label given to plugins from developers whose identity Anthropic has verified.

*Which parts run on my own machine?*
Two components are marked "Runs on your computer". They are Aurora Dsql and Cloudwatch.

*Does any part connect to a named address?*
One does. The listing states that the Awsknowledge component connects to knowledge-mcp.global.api.aws.

*Is anything tied to a particular moment?*
The plugin includes a component called PostToolUse, and the listing says that it "Runs after a tool call". The entry gives its timing and does not spell out what it does at that point.

*What is Aurora DSQL, which the component names refer to?*
In the listing's words it is "serverless, distributed SQL", mentioned in the context of developing applications. That wording appears in the description of dsql, the plugin's component for building with Aurora DSQL, which is listed separately from the Aurora Dsql component that runs locally.

*How is the plugin added?*
The listing page carries an "Add to Claude" link, which opens in a new tab.